**Q: Leaving the flows aside, what tools does a shopping agent in anthropics/commerce-agents always have?**

Every shopping agent in the commerce-agents reference has nine base tools, whichever flows have been added: `load_skill`, `get_cart`, `add_to_cart`, `update_cart_item`, `remove_from_cart`, `get_preferences`, `get_fulfillment_options`, `checkout` and `present_suggestions`. A tenth, `present_disclosure`, is conditional and is present when `enable_disclosures` is set.

A flow such as `search-discovery` or `customer-care` brings further tools on top of this set. Since cart and checkout tools are part of the base set, the commerce-builder plugin's `/add-commerce-flow` command does not count cart or checkout among its ten flows.